Luis, Primary Owner of a marketing agency's Claude Enterprise plan, plans to treat the company-wide download as a backup of the artifacts his designers created, including their comment threads and older drafts.

That plan won't work. A Claude organization data export lists artifacts as links, but it doesn't include artifacts' text, files, saved data, comments, or earlier versions. Files uploaded to artifacts are also left out. One detail is in transition: Anthropic is removing artifacts' saved data from exports, and until that change reaches Luis's organization, his export may still include saved data. He shouldn't rely on it being there. To keep a copy of an artifact, he or a designer with access opens it and exports or downloads it, if that's available.